**Three signals for `self_hosted`**

`self_hosted` is the Claude Managed Agents environment type in which the developer's own worker executes the agent's tools, while Anthropic still runs the agent loop. The alternative is `cloud`, a sandboxed container that Anthropic provisions per session. Three signals favor `self_hosted`:

- The tools must run on the developer's own infrastructure.
- Secrets can't leave that infrastructure.
- The job needs binaries or data that the cloud container won't have.

Absent these, use `cloud`.